**Q: A coworker's Claude Code footer flashes `← 2 done` and changes color, but mine never does. What controls that?**

In a regular `claude` session, the footer briefly shows a finished count, such as `← 2 done` for two, when background sessions finish successfully and none are waiting on your input. The waiting count in that spot (for example `← 2 agents`) briefly changes color when it rises or falls and when a background session finishes successfully.

Two things suppress this. With `prefersReducedMotion` turned on, you see neither the color change nor the `done` count. In screen reader mode, the `←` hint and all its counts are hidden. These indicators belong to agent view, which is in research preview and may change.